**Q: I'm parsing the raw JSON of a cost report myself. Where are the project ID, tag value and money nested?**

Start at the response's `data` list, which holds the rows. In a Usage and Cost Analytics API cost report grouped by claude.ai project and project tag (beta, Claude Enterprise), the project ID and tag value are in each row's `group`, and `currency`, `amount`, `list_amount` and `requests` are in `cost`. Every row also has `starting_at` and `ending_at`. Here is one row, with the other `group` fields omitted:

```json
{
  "starting_at": "2026-11-01T00:00:00Z",
  "ending_at": "2026-12-01T00:00:00Z",
  "group": {
    "claude_project_id": "claude_proj_01KGp4eZNug9ri4kE35RSppq",
    "tags": {"claude_project": {"cost_code": "CC-4410"}}
  },
  "cost": {
    "currency": "USD",
    "amount": "86400.000000",
    "list_amount": "96000.000000",
    "requests": 3120
  }
}
```

Both amounts are in cents.